Traces that omit subagent turns and settings that stop short of a subagent are two gaps to close before iterating on a Claude-powered flow against an eval. The second gap gives no warning. A developer may swap the model, adjust effort or rewrite the prompt each round while a subagent never receives the new value, making all those rounds no-ops. Confirming that every spawned subagent gets the tuned parameters, and that its turns are recorded, is the propagation check that precedes a hill-climb.